**Retrospective: why our Claude API forecast came in under the invoice**

Last quarter we forecast Claude API spend by pulling token totals from the Usage and Cost Analytics API (`GET /v1/organizations/analytics/usage`) and pricing them at each model's standard rate. The invoice was higher. Because we had reports, nobody had opened the code that builds our requests. That was the first error: a usage report counts tokens, but it cannot describe how a request is constructed, so a cost profile reads the request-building code even when the reports are available.

Reading the code surfaced two items that raw token counts do not reveal.

*Premium-billed parameters.* One service set `speed` on its requests. On the Claude API, `speed` and `inference_geo` are price modifiers, meaning that a request carrying one is charged above the standard rate. We then checked every other parameter we send, since these two are not necessarily the complete list. We took the actual rates from Anthropic's Pricing page rather than from memory.

*Refusals.* A noticeable fraction of one endpoint's responses finished with `stop_reason: "refusal"`. Our model had treated those as costing nothing. Some refusals are billed, and when they form a meaningful share of responses they need their own line in the estimate.

Changes to our forecasting process:

1. Every forecast includes a read of the request code, with or without report access.
2. The forecast lists each premium-billed parameter and the traffic that sets it.
3. The share of responses ending in a refusal is measured, and sized separately when it is significant.